When a user wants transcript-capable or playback-oriented resources for a Zoom meeting, the target meeting has to be identified first. The partner-built Zoom plugin in Anthropic's knowledge-work-plugins repository handles this with a search followed by a recording lookup, passing the meeting ID or UUID as `meetingId`:

```text
Step 1:
search_meetings
  q: "all hands"
  from: "2026-03-01"
  to: "2026-03-06"

Step 2:
get_recording_resource
  meetingId: "MEETING_ID_OR_UUID"
```

Both `search_meetings` and `get_recording_resource` are Zoom MCP (Model Context Protocol) tools. In the plugin's zoom-mcp skill, this pairing is titled "Search Then Inspect Recording Resources".